Exploration is the only use for which AWS recommends one of the two token types accepted by Claude in Amazon Bedrock. That type acts with the permissions of the IAM user that owns it. Its lifetime is governed by an expiration date, and when none is set it goes on working with no expiry. This is the long-term bearer token, one kind of Amazon Bedrock API key.